# Worked example: moving a developer from an API key to an eligible Claude Code session

An IT administrator is preparing computers before the Primary Owner applies the HIPAA configuration, the Claude Enterprise setting for organizations that have a Business Associate Agreement with Anthropic. On one laptop the administrator runs `claude`, enters `/status`, and finds no `Login method` reading `Claude Enterprise account` on the **Status** tab. The developer has been authenticating with a Claude Console key in `ANTHROPIC_API_KEY`, a connection that isn't eligible.

The administrator turns to managed settings, which an organization deploys to its computers. They can block cloud providers, gateways, and credentials set with `ANTHROPIC_API_KEY`, `ANTHROPIC_AUTH_TOKEN`, or `apiKeyHelper`. After developers back up local work, the administrator deploys Anthropic's sample, with the real organization ID in place of the placeholder:

```json
{
  "forceLoginMethod": "claudeai",
  "forceLoginOrgUUID": "xxxxxxxx-xxxx-xxxx-xxxx-xxxxxxxxxxxx",
  "allowedProviders": ["anthropic"],
  "cleanupPeriodDays": 30
}
```

Waiting for the HIPAA configuration isn't necessary, because managed settings apply with or without it. This file steers sign-in to a Claude Enterprise account, shuts out cloud providers and gateways, and fixes local session data retention at 30 days. With `forceLoginMethod` or `forceLoginOrgUUID` set, Claude Code refuses the API key session.

The developer signs in with a Claude Enterprise account and enters `/status` again. `Login method` and `Organization`, which appear for claude.ai sign-ins, now show `Claude Enterprise account` and the organization's name. The administrator still treats the sample as a starting point, since the organization must decide and confirm what its environment needs.